The Find Your Great connector, which lets Claude consult a user's record of work, has 44 tools according to its Claude marketplace listing. The listing states that all 44 are read-only and that the connector never writes to the user's account on behalf of an AI client. Claude can therefore read the record through these tools but not alter it.